Custom skills for Claude, which add specialized knowledge and workflows, work best when they have five qualities. A strong skill solves a specific, repeatable task. Its instructions are clear enough for Claude to follow. It includes examples when they help, and it defines when it should be used. Finally, it stays focused on one workflow and does not try to do everything.